The release status of Claude Managed Agents, Anthropic's pre-built agent harness, is beta on every platform that carries it, and its beta header is `managed-agents-2026-04-01`.

| Platform | Status |
| --- | --- |
| Claude API | beta |
| Amazon Bedrock | beta |
| Claude Platform on AWS | beta |
| Claude Models on Google Cloud (Anthropic managed) | beta |

Some features and some session behavior on the last three platforms differ from the Claude API. A session is a running agent instance.